Copies sitting in a private registry get used only after you point the MCP tunnel stack in Claude Enterprise at them, and the settings differ by tool. A Docker Compose host needs `PROXY_IMAGE` and `TUNNEL_CLIENT_IMAGE` set in `.env`. A Helm install needs the pull Secret listed under `imagePullSecrets` and the values below, with `digest` added only for images built for a forward proxy.

```yaml
gateway:
  image:
    repository: <your proxy image repository>
tunnel:
  client:
    image:
      repository: <your tunnel client image repository>
```